**Endpoint and identifier for Amazon Bedrock callers**

On Amazon Bedrock, a single endpoint serves Claude Fable 5.2, and the model is identified differently from other platforms. Requests are addressed to `bedrock-runtime` and carry an inference profile ID such as `global.anthropic.claude-fable-5-2`. Code running against the Claude API, Claude Platform on AWS, Microsoft Foundry or Claude Models on Google Cloud uses the plain model ID. When upgrading from Claude Fable 5.1 on those platforms, the string to send is `claude-fable-5-2`.